Hiding or changing the attribution on commits and pull requests in Claude Code is done with the `attribution` setting, which takes over from the deprecated `includeCoAuthoredBy`. Attribution is a separate matter from the built-in instructions about commits and pull requests that sit in Claude's context. Taking those instructions out is the job of `includeGitInstructions`, a key accepted in user, project, local, and managed settings files.